**Adding an auto mode allow rule**

**Auto mode allow rules** is the Claude Tag list where admins pre-approve actions for Slack sessions. To add a rule:

1. Go to **Claude's access > Channels** at `claude.ai/admin-settings/claude-tag?access=channels` and open the scope's page: **Slack** for the whole organization, a workspace, or a channel.
2. On the **Advanced** tab, find **Auto mode allow rules** under **Sessions**.
3. Select **Add rule** and write one plain sentence.

Editing the list needs the same admin access as the scope's other **Advanced** settings. Keep rules narrow, because the named actions run without in-the-moment approval.